`GET /v1/organizations/me`, the Claude API's beta Get Current Organization endpoint, has an example 200 response with three fields. The `id` field holds the sample value `12345678-1234-5678-1234-567812345678`, `name` holds `Organization Name`, and `type` holds `organization`. Together they describe the organization associated with the API key that authenticated the request.

```json
{
  "id": "12345678-1234-5678-1234-567812345678",
  "name": "Organization Name",
  "type": "organization"
}
```